"Pillar 3 — House style" is the part of the in-house path of `/cold-start-interview` that captures how a litigation team writes. The skill, which belongs to the litigation-legal plugin in Anthropic's claude-for-legal repository, tells Claude to begin by asking for an existing house-style guide, template board memo, hold-notice template or exemplar demand letters. The user can paste the contents, share file paths or say "no", and Claude walks the structured questions only if there is nothing to share. When no guide or templates were uploaded, Claude offers to write the house-style rules up as a standalone style memo.